On a busy afternoon, a plant buyer asks Claude to prepare a request for bids on a housing. The supplier requirements captured when the plant was first set up can't be found, and she asks whether Claude could just fill in the usual ones.

The Claude for Manufacturing plugin's supplier-quote-request skill rules that out. When the quality clause set captured during the `onboarding` skill is unavailable, it tells Claude to list the clauses found on the current part record and flag the whole set as unverified. Claude is told not to assemble a plausible standard list from what plants usually require. The skill's reason is that "a confidently wrong clause list is worse than an admitted gap, because the buyer will not re-check it." She receives the part record's clauses, with the entire set marked unverified.